Storing a short-lived model gateway token spares a self-hosted Claude Managed Agents server from asking for a new one on every model call. The server skips storage in one case under `supplier: oauth_exchange`: nothing tells it when the token expires. It then sends the token once and asks again for the next call. To avoid this, have your token endpoint return `expires_in`, or issue tokens that carry an `exp` claim.